**Evidence about outcomes and staff**

Outcome data for a program area should show the people served, their number, the time span and the results, and the figures must be real and traceable to real sources. Key staff are described by the credentials, degrees, licenses and years of experience they actually have, while the makeup of the board is included when funders request it. Those requirements come from the grant-rfp-writer skill in Anthropic's Small Business plugin, which stores the material in the programs and people parts of its organization profile.